The finance administrator of a university neuroscience lab is drafting next year's software budget. A professor wants an AI research application, and the administrator needs to know whether it is another line item or whether a no-cost version would do.

Claude Science has no separate license and no free tier. It draws down from the usage limits of the user's existing Claude plan, which can be Pro, Max, Ultra, Team, or Enterprise. The cost question is therefore about which Claude plan the lab's members hold and how much of its limits they use.

Her lab may qualify for help. Anthropic offers a subsidized Team plan for academic and nonprofit research labs. To check eligibility, she can contact the Anthropic account team or visit Anthropic's life sciences solutions page.